`items.auth.static_bearer` is a nested schema in the `anthropic_beta_vault_credentials` data source of the Anthropic Terraform provider, the data source that lists the credentials held in a vault. It has a single read-only attribute, `mcp_server_url`, typed as a String and marked Sensitive. That attribute holds the URL of the MCP server that the credential authenticates against. The provider itself is public beta, pre-release software, and breaking changes may require updates to a configuration.

```
items.auth.static_bearer
  mcp_server_url  (String, Sensitive, read-only)
```